**Where procured credit goes**

When an agency procures credit for Claude for Government, Anthropic adds that credit to a funding pool it has set up for the agency's tenant. The pool's balance is kept as a dollar amount, and usage on self-managed seat tiers draws from it directly. Both creating the pool and adding credit to it are done by Anthropic. This pool is called a billing account.